**Radio buttons or checkboxes: picking an MCP enum kind**

In a user interface, radio buttons let a person choose one option and checkboxes let a person choose several. The Model Context Protocol (MCP) gained a matching schema distinction through SEP-1330, created on 2025-08-11. When exactly one answer is allowed, the radio-button case, the fitting schema is a single-select enum. When the user may mark multiple entries, which applications commonly ask for, the checkbox case calls for a multi-select enum. Changes made after SEP-1330 was finalized appear only in the current MCP specification and changelog.